# Design note: how the model connection shaped Claude Desktop v18.57950.1

Several third-party (3P) changes in Claude Desktop v18.57950.1 (2026-12-08) depended on how the app reaches its model. An administrator can sort them by connection type.

## Through a gateway

A gateway has to pass along what the app sends, and two changes relied on that.

Tool search, in which Claude loads connector tools only when it needs them, became the default on most gateways. It comes with a new beta value. A gateway that refuses that value with an error other than 400 or 422 makes requests fail. The opt-out is `toolSearchEnabled` set to `false`.

Auto mode in Code had a breaking change where Anthropic has ended its built-in check. In two cases Code asks people to approve risky actions or refuses them: when `inferenceGatewayAutoModeServerChecks` is `false`, and when the provider's check can't pass the gateway. The repair has an order. First let the check pass, then remove the `false`.

## Bedrock, Vertex AI, Foundry and most gateways without the Admin Console

Support for `WorktreeCreate` hooks on Linux SSH hosts arrived switched on for these setups. When Worktree is on, a new session does its work in the folder from the hook, so the hooks on each host need checking. An `EnterWorktree` entry in `disabledBuiltinTools` disables the feature.

## A Claude API key or Console sign-in

The default model changed. It had been the newest model, and it became the same default as Claude Code in the terminal. A model that a person had picked stayed as it was, and so did an administrator's model list.